A quote from an earnings call has to be attributed to a named speaker at an approximate timestamp, and a key statistic has to be footnoted to a specific page or slide. A guidance change needs two citations, current and prior, while the comparison with consensus needs a dated consensus source. Figures cite a document and date; tables cite a document. These attribution rules are the mandatory Citations checks in Step 15 of Anthropic's earnings-analysis skill, kept in the anthropics/financial-services repository.